A freelance app designer has taken on a booking tool for a yoga studio, and the owner wants several kinds of pictures: the steps a customer follows, the order of messages between app and server, and rough screen layouts. She wonders whether one tool inside Claude can cover them all. The Whimsical plugin for Claude can create flowcharts, sequence diagrams, architecture diagrams, mind maps, wireframes and interactive UI designs. For her project, the customer's steps suit a flowchart, the message order suits a sequence diagram, and the screen layouts suit wireframes or an interactive UI design. She adds Whimsical from the Claude marketplace, connects her Whimsical account, and asks Claude for each type by name.